**Comparison: what the portfolio system supplies and what the advisor supplies**

The file `partials/rules/report-only-systems.md`, in the GitHub repository anthropics/claude-for-financial-advisors, is part of Anthropic's Claude for Financial Advisors plugin. It governs portfolio systems whose tools identify households and accounts, look up a current value and run reports, while returning no structured holdings. Under its rules, the system and the advisor each contribute different things.

| Item | Where it comes from | What the rules say |
| :--- | :--- | :--- |
| Household or account, with its current value, owner or address | The system | These lookups are reads and need no confirmation. |
| List of reports and a report's parameters | The system | These are also reads that go ahead unconfirmed. |
| A finished report | The system | The run is a job, which the advisor confirms first. |
| A replacement for a report link that no longer works | The system | Claude runs the report again, confirmed first the same way, and does not troubleshoot the link. |
| Holdings, with quantity, market value and cost basis | The advisor | They arrive as an upload, an export or a paste. |

The last row follows from the definition of these systems. They have no structured holdings to return, so the rules make the advisor the provider of holdings.

The fourth row covers the case of an advisor who comes back to a report link and finds it dead. The fresh run is a job like the first one, so the advisor's confirmation precedes it again.